**Q: Which tools does the Meko plugin give an agent for working with memory?**

The Meko plugin in the Claude marketplace lists eight memory tools, all with the `memory_` prefix:

- `memory_add`
- `memory_search`
- `memory_get_all`
- `memory_get_by_id`
- `memory_update`
- `memory_promote`
- `memory_delete_by_id`
- `memory_delete_all`

Agent memory is one of the kinds of shared context that Meko keeps, together with conversations and knowledge base documents. Meko saves AI conversations and extracts facts from them into searchable memory. The get and delete tools each come in two forms, one ending in `_by_id` and one ending in `_all`.